**I've wired up both pages for Zoom Cobrowse. Can I just test it with two tabs in one window?**

That isn't the setup the zoom-cobrowse-sdk skill in the partner-built Zoom plugin describes. It says to open two separate browsers, or one incognito window plus one normal window. In the customer browser, load the customer page, click "Start Cobrowse Session" and note the 6-digit PIN that appears. Switch to the agent browser, open the agent page and type in that PIN. When the session connects, the agent can see the customer's page. From there you can try the features: annotations, data masking and remote assist.